**A `for` loop with no exit condition around a Claude tool runner looks like an infinite loop waiting to happen. How does it end?**

It has two exits. A `break` at the end of the `try` block fires on success, and the `catch` rethrows API errors, deliberate stops and anything once `attempt >= 2`.

```typescript
class TruncatedToolInput extends Error {}

for (let attempt = 0; ; attempt++) {
  try {
    for await (const messageStream of runner) {
      for await (const event of messageStream) { /* print deltas */ }
      const message = await messageStream.finalMessage();
      attempt = 0;
      // stop_reason checks
    }
    break;
  } catch (err) {
    if (err instanceof Anthropic.APIError || err instanceof TruncatedToolInput || attempt >= 2) throw err;
    runner = client.beta.messages.toolRunner({ ...runner.params });
  }
}
```

Every completed turn of the streaming TypeScript runner resets `attempt` to 0, so the cap counts back-to-back failures, not the total across the conversation.